A wedding-seating app lets couples photograph hand-drawn table plans, and its developer worries that Claude might squash a wide photo into a fixed shape before reporting where each table sits. That does not happen on the Claude API. When an image is too large, Claude shrinks it while preserving its aspect ratio, and two limits govern how far. The edge limit caps the length of either side. The visual token budget caps the image's token cost, `⌈width / 28⌉ × ⌈height / 28⌉`. Claude settles on the largest proportional size that passes both tests together; passing only one is not enough.

The values depend on the model's resolution tier: 1,568 px and 1,568 tokens on the standard tier, 2,576 px and 4,784 tokens on the high-resolution tier. To predict the size that the table coordinates refer to, the developer checks both numbers for the model in use.